**What never reaches the decision step in the daily Security posture check?**

*I want a filter list before I compare stored Activity Feed data with Compliance API results.*

On the stored side, drop any attestation activity whose `action` is something other than `attested`, `changed`, `renewed`, `cleared`, or `lapsed`. It stays out of the whole check, and each new `action` value gets flagged for review once. Also set aside activities for a control that has no entry in the endpoint's response. Report that control as not in the response, and never as `passed`.

On the response side, skip entries whose `status` is `descriptive`, `not_applicable`, or `not_evaluated`. The last one has an extra effect: a run on which a control shows `not_evaluated` does not count for that control.